**Which key a region uses during a replacement**

The key configured for a region and the key that region currently applies can differ for Claude on Google Cloud's Agent Platform. If a replacement customer-managed key is still `pending` or has `failed`, the region's applied key is the earlier one. The beta Google-managed project data controls in the Claude API list configured keys in `external_key_ids`, while each region's status under `cmek` reports the External Key in force, or `null` if there is none. That per-region field is `effective_external_key_id`.